Withheld instructions are a behavior of the Compliance API's user preferences endpoint, which is in beta. Beginning January 5, 2027, the endpoint held back the saved instructions of some members. Those affected are some of the members who were part of a domain claim or who started moving their personal account's data into an organization. They appear to have no instructions, and that remains so even if they save new ones later.